**`controls[].id`, `organization_id`, `attested_at`: join keys in a Security posture response**

`controls[].id` in a Compliance API Security posture response equals `control` on a stored attestation activity, except that an activity naming `mdm_cowork_required_organization` counts as one for `mdm_chat_required_organization`. The response's `organization_id` equals the activity's `organization_uuid`; the activity's own `organization_id` has the `org_` prefix. Where the response shows the attestation, `attestation.attested_at` is the same time as `created_at` of the newest `attested`, `changed`, or `renewed` activity. Compare those two as times, never as strings.